# Annotated Request: An MCP-Enabled Claude Managed Agent, Field by Field

Below is a body for `POST https://api.anthropic.com/v1/agents` in Claude Managed Agents, sent over raw HTTP with the beta header `anthropic-beta: managed-agents-2026-04-01`. It gives the agent an MCP server, which is an external server that supplies tools.

```json
{
  "name": "MCP Agent",
  "model": "claude-opus-5-6",
  "mcp_servers": [
    { "type": "url", "name": "my-tools", "url": "https://my-mcp-server.example.com/sse" }
  ],
  "tools": [
    {
      "type": "agent_toolset_20260401",
      "default_config": { "permission_policy": { "type": "auto" } },
      "configs": [
        { "name": "web_fetch", "enabled": false },
        { "name": "web_search", "enabled": false }
      ]
    },
    { "type": "mcp_toolset", "mcp_server_name": "my-tools" }
  ]
}
```

- **`mcp_servers`** declares the server by URL and labels it `my-tools`.
- **`mcp_toolset`** is the matching half. Its `mcp_server_name` repeats that label exactly.
- **`agent_toolset_20260401`** sits in the same `tools` array, so the two toolsets are combined on one agent.
- **`default_config`** sets the `auto` permission policy, under which a tool call can pause for your approval. Answer `deny` when nobody is watching the run, and never answer `allow` to every paused call.
- **`configs`** switches off `web_fetch` and `web_search`. Enable either one only when the job as described needs the web.

The response contains the agent's `id`. Only once the agent exists can a session start, through `POST /v1/sessions`:

```json
{
  "agent": "agent_abc123",
  "environment_id": "env_abc123",
  "async_tools": { "type": "enabled" },
  "vault_ids": ["vlt_abc123"]
}
```

Here `agent` is simply the ID as a string. `environment_id` names an environment created earlier, and `vault_ids` attaches the vault that holds the credentials for the MCP server's URL.